Suppose List Slack Workspaces, filtered by `slack_workspace_id`, answers `404` for a workspace in your company's Slack Enterprise Grid that no other organization has connected, although your Grid connection is active. Listing its channels fails the same way, as does looking up a channel in it that isn't set up. In the beta Claude Tag API for Claude Enterprise organizations, that pattern fits a workspace you own that isn't set up yet. One request sets up a channel and, with no settings, the workspace as well, so that it behaves like any other: Set Up Slack Channel.